**Q: I'm about to write my first Claude Code mod. What techniques could I pick up from reading Blast Radius?**

Blast Radius, in the `anthropics/claude-code-playground` repository, holds risky shell commands for a Proceed or Cancel decision. Its README names three patterns that it demonstrates:

- **Holding a tool call.** It holds a `tool.call` until the user answers, and refuses by returning `{ deny }` with a reason that Claude can act on.
- **One report, two places.** It draws the same report in a `Pane`, or in the `AbovePrompt` band (the area above the prompt) when the terminal is too narrow for a pane.
- **Measuring safely.** It measures with `$.process.run`, passing paths as arguments so that nothing in them runs as shell.